Teams choosing where to run a Claude agent that reasons between tool calls have several platforms available. Microsoft Foundry, Claude Platform on AWS, Amazon Bedrock (bedrock-runtime included), Claude Models on Google Cloud (whether Google managed or Anthropic managed), and the Claude API itself all offer the capability as stable. On ZDR, it is eligible, though Covered Models carry restrictions. These terms describe thinking across tool calls on Claude Platform.